**What stands in for `read:org_audit`?**

**Q:** Our old Claude Admin API key has `read:org_audit`. I'm creating its replacement on admin.claude.com under Centralized Management. Which scopes do I pick?

**A:** When a key created under Centralized Management (one that works across all organizations under your parent organization) replaces a key with `read:org_audit`, select these four scopes instead:

- `read:compliance_activities`
- `read:compliance_user_data`
- `read:compliance_org_data`
- `read:rbac_groups`

If your program reads members, invites, or custom roles, also create a `read:members` key in each organization.

Creating a key with Compliance API scopes on admin.claude.com requires the parent organization owner role. The parent organization must be enrolled in Centralized Management and include a Claude Enterprise organization. Delete the `read:org_audit` key only after checking that your program's calls succeed.